The comps-analysis skill, in the market-researcher plugin of Anthropic's financial-services GitHub repository, directs Claude to end the valuation section of a comparable company analysis with a statistics block structured like the one in the operating section. The block shows Maximum, 75th percentile, Median, 25th percentile and Minimum for every metric. One blank row separates it visually from the company data, and the skill says not to add a "VALUATION STATISTICS" header row.